A contractor building an internal dashboard for a university lab notices that his table of requests for higher spending caps never shows more than twenty rows, although the lab manager insists there are well over a hundred.

Twenty is the default page size. The Claude API's List Spend Limit Increase Requests endpoint, `GET /v1/organizations/spend_limit_increase_requests`, takes an optional numeric query parameter named `limit`, which defaults to 20, has a minimum of 1 and has a maximum of 1000. The contractor can raise it anywhere within that range:

```bash
curl "https://api.anthropic.com/v1/organizations/spend_limit_increase_requests?limit=200" \
    -H 'anthropic-version: 2026-10-21' \
    -H "Authorization: Bearer $ANTHROPIC_API_KEY"
```

For a widget that shows only the newest request, `limit=1` is enough, since results come most recent first. Beyond 1000 results, he continues with the `page` parameter, using the `next_page` cursor from the previous response.